One configuration value names the model for a white-label restaurant-menu designer, and resellers deploy the product on different clouds. Its agent suggests dish descriptions while print layouts build. The developer wants that value to stay the same model everywhere.

The agent uses async tools in Claude Managed Agents, which let it keep replying during tool calls. The feature is in beta on the Claude API, Claude Models on Google Cloud (Anthropic managed), and Claude Platform on AWS. Every model on the AWS list also appears on the list for the other two, so the AWS list is the portable set: Claude Fable 5.2, 5.1, 5; Claude Opus 5.6, 5.5, 5, 4.8; Claude Sonnet 5.6, 5.5, 5; and Claude Haiku 5.5.

Claude Sonnet 5.6, for instance, works as the shared choice. Claude Mythos 5.2, 5.1, and 5 don't carry over to Claude Platform on AWS.